**Which webhook events exist for memory stores in Claude Managed Agents?**

There are three. Webhooks in Claude Managed Agents (beta) are notifications of major state changes sent to an endpoint you register, and the memory store group covers the lifecycle of the store:

- `memory_store.created` fires when a store is created. The creator can be you, or an Anthropic-operated process that clones one of your existing stores, so a handler may see this event for a store your code never made.
- `memory_store.archived` fires when a store is archived. Archiving a store that is already archived emits nothing.
- `memory_store.deleted` fires when a store is deleted, and that includes deleting a store that had already been archived.

An endpoint receives only the event types it is subscribed to, so select each of these that you need.